**Q: Our group has to declare what we'll use Binder Gauntlet for. I assume we write that statement from scratch?**

No. Binder Gauntlet, the miniprotein binder design skill in Anthropic's `anthropics/life-sciences` marketplace, comes with a statement in `DECLARED-USE-CASE.md` to paste and adapt. It covers computational design and in-silico screening of de novo miniprotein binders against named protein targets, done by protein-engineering and computational-biology staff with open-source design and structure-prediction tools on compute the organisation controls.

The statement includes the wording "every panel reviewed by a protein scientist before anything is ordered or expressed; no toxins, no pathogen proteins, no patient data." The guide advises tailoring it to your actual targets and team, because a specific statement makes monitoring simpler.